Tomás works the internal help desk at a logistics company. A developer messages him that she cannot find a button in Claude Code's chat panel in VS Code. Tomás knows the extension has two designs with different controls, but he can't see her screen and doesn't want to guess which instructions to send.

The Claude Code VS Code extension has a quick test for its **New Look** setting, which determines the design of the chat panel and the sessions list. Tomás asks her to click into the prompt box, where she writes messages to Claude, and type `/`. If an entry named **Turn off new look** appears, that window has New Look on.

The result describes the window where she typed. If she has several VS Code windows open, she should run the check in the one where the button is missing.